**The one level that a Claude Tag script can't write**

Automation built on the Claude Tag API (beta, limited to Claude Enterprise organizations) reaches channels and workspaces but stops there. If a rollout plan calls for a new value at the organization level, such as a default model for every workspace, that step belongs to an organization owner working in claude.ai. The level in question is the organization's Slack defaults, and it is edited mostly on the Slack page of the Claude Tag admin settings.